When a chain of climbing gyms launched route-description sessions for all its locations together, some helpers simply stopped. The developer's script replied "continue" instantly, over and over.

In Claude Managed Agents (beta, header `managed-agents-2026-04-01`), including the threads of workflow runs, which execute agent-written programs that run many agents, the server limits how much all of an organization's sessions do each minute. A thread that meets this limit stops, and its own stream gets a `session.error` whose message names a rate limit. Because the limit spans the organization, activity in other sessions contributes to it.

The script should wait a minute and then ask the agent to continue. Sessions with async tools behave differently on one point: when a tool call meets this limit, the server retries the call instead.